**The SDK refuses my long request. Is the API rejecting my parameters?**

I call `client.messages.create()` without streaming, with a very large `max_tokens`, and get `ValueError`. I assumed the Claude API disliked the value.

**Answer:** That error is a guard in the Python SDK. The SDK refuses a non-streaming request that it estimates will take more than about 10 minutes, because idle connections drop, and a large `max_tokens` triggers that estimate. Any of three changes suppresses the guard: pass `stream=True` to `messages.create()`, use `messages.stream()`, or explicitly override `timeout`. Streaming with the helper still yields one complete message:

```python
with client.messages.stream(
    model="claude-opus-5-6",
    max_tokens=64000,
    messages=[{"role": "user", "content": "Write a long report"}]
) as stream:
    final_message = stream.get_final_message()
```